**Notice submitted. What gets logged afterwards?**

Once a DMCA notice drafted in send mode has been submitted, the takedown skill in Anthropic's claude-for-legal ip-legal plugin has Claude write a post-send record here:

```
<matter-folder>/takedown/<slug>/submission.md
```

That record captures seven things: the service provider, the designated agent used (its address or web form URL), the date submitted, the confirmation ID if one was returned, the URLs targeted, the counter-notice watch date, and that the legal hold was refreshed. The skill puts the counter-notice watch date at generally 10–14 business days.